# How to extend the reference commerce agents for a vertical

These steps follow the commerce-architecture skill of commerce-builder, the Claude Code plugin in Anthropic's `anthropics/commerce-agents` repository. A vertical here means a deployment for a particular line of business, built on the repository's core packages.

1. **Leave the core packages alone.** The skill says not to add a domain tool to a core package. Add UI through `PresentationExtension`, and hold the rest in the vertical's own code.

2. **Fill components from server records.** A price, a figure, or a term is never something for the model to author, since components are joined from server records. The commerce-ui-tools skill covers this.

3. **Sort new rules by how often they apply.** A rule needed on most turns goes in the static prompt, and the skill warns against placing it in a skill. A rule about one tool goes in that tool's description, and the skill warns against placing it in the prompt. Skills are kept for the minority of requests that need a multi-step procedure.

4. **Design any delegate within its contract.** A `DelegateExtension` is the form that a second model call takes. Plan for it to work from a brief and the handles in `DelegationContext`, because neither the conversation nor the executor is passed to it. Define the `result_model` that its one result is validated against. Assign it no task that involves writing, presenting, or calling another delegate, as it can do none of these.